Before signing off a release plan, Daniel, a product manager at an events company, asks his engineers when exactly their embedded meeting page had to start carrying credentials to enter other companies' calls. One engineer remembers February and another remembers March.

Each engineer remembers one of two separate dates. The Zoom plugin in Anthropic's knowledge-work-plugins repository includes an error reference for the Zoom Meeting SDK for Web, and it lists two enforcement dates for the OBF token (App Privilege Token):

- From February 7, 2026, if an OBF token is provided, it must be valid, meaning not expired or malformed.
- From March 2, 2026, an app cannot join external meetings without a valid OBF or ZAK token.

The first date applies only to joins that already send an OBF token. The second makes a valid token of either kind a requirement for external meetings, so Daniel records both in his plan.